Work with Claude can end up hidden from colleagues for no reason, leaving them unable to read it or build on it. In Claude Tag this is the result of sending every request through DMs or private channels. Reserve those two for tasks that belong to just you or just one group, and take the rest to a public channel.